# Worked Example: Choosing a Zoom Base URL from the Token Response

The API Architecture reference in the Zoom Plugin for Claude includes a Node.js function, `getZoomClient(accountId, clientId, clientSecret)`, that decides at run time which Zoom host to call. Its opening half looks like this:

```javascript
async function getZoomClient(accountId, clientId, clientSecret) {
  const credentials = Buffer.from(`${clientId}:${clientSecret}`).toString('base64');

  const tokenRes = await fetch('https://zoom.us/oauth/token', {
    method: 'POST',
    headers: {
      'Authorization': `Basic ${credentials}`,
      'Content-Type': 'application/x-www-form-urlencoded'
    },
    body: `grant_type=account_credentials&account_id=${accountId}`
  });

  const tokenData = await tokenRes.json();
  const baseUrl = tokenData.api_url
    ? `${tokenData.api_url}/v2`
    : 'https://api.zoom.us/v2';
```

The first step joins the client ID and secret with a colon, encodes them in base64 and sends them in an `Authorization: Basic` header. The POST goes to `https://zoom.us/oauth/token` as a form-encoded body that names the `account_credentials` grant and the account ID.

Next comes the routing choice. Zoom's token response carries `api_url`, a field indicating the user's data region. If it holds `https://api-eu.zoom.us`, `baseUrl` becomes `https://api-eu.zoom.us/v2`. If the field is absent, the function falls back to `https://api.zoom.us/v2`. That fallback still reaches the API, because the reference says the global URL works regardless of user region and that regional URLs exist for data residency compliance rather than as a requirement.

Both branches end in `/v2` since all Zoom REST requests use HTTPS with that version in the path. GraphQL calls would not use this base; they go to `https://api.zoom.us/v3/graphql`.

The function then returns an object whose `request` method sends calls with an `Authorization: Bearer` access token and JSON bodies, and throws an error carrying the HTTP status and the response's `message` when a response is not OK.